Access Transparency, which records Anthropic personnel's views of covered content, turns on at one of two scopes. At organization scope, the customer contacts its Anthropic account representative, Anthropic confirms eligibility and enables the capability, and all workspaces are covered. At workspace scope, an organization with Enterprise Frontier Safeguards or Enterprise Data Controls makes no request. The feature turns on automatically for a workspace after certain steps there, on Claude Platform, Claude Platform on AWS and Claude Models on Google Cloud (Anthropic managed).